Marisol leads a small developer-tooling group that spent a quarter building internal add-ons for the company's coding assistant. Her director asks whether anyone actually uses them, and she has no numbers.

Claude Code can supply them. Once telemetry is enabled, Claude Code exports OpenTelemetry data, whether it runs on developer machines or on cloud workstations. The export covers sessions, active time, lines of code, commits, pull requests, tokens and cost, broken down by user, team and model. Anthropic's October 27, 2026 article on managing Claude Code costs and ROI on Google Cloud adds that the most recent Claude Code releases also break usage down by skill, plugin, agent and MCP server. That second breakdown answers Marisol's question, because it shows which of the organization's internal skills and plugins get adopted. She needs a recent release and must enable telemetry first.